**If my teammates install my Claude Code plugin with a gopls config, does gopls get installed for them automatically?**

No. The plugin's LSP configuration only sets up the connection to the language server, and the binary has to be on each machine already. Claude Code takes the `command` value from the server's entry, such as `"command": "gopls"` in `.lsp.json`, and starts it by name from the user's `PATH`.

On a machine where that binary can't be found, the server fails to start. To confirm the failure, launch with `claude --debug` and look for this log line:

```text
LSP server <name> failed to start
```

Each teammate needs `gopls` installed and reachable on their own `PATH`.